A one-page summary of yellow and red accounts before a Friday call may need three sources: a login-protected customer health dashboard with no connector, the past 30 days of activity from each customer's Drive folder, and recent threads in the #customer-success Slack channel. One request in Claude Cowork can cover them all. Claude collects the Drive and Slack context, gets the dashboard data through Claude in Chrome in the user's signed-in session, and builds the summary in the user's folder.